**Our company already has a commitment with Anthropic. How do we buy CrowdStrike's Charlotte AI, and does that commitment count for anything?**

It does count. CrowdStrike® Charlotte AI™, CrowdStrike's Claude-powered agentic security analyst, is available through the Claude Marketplace, and an organization with an existing Anthropic commitment can apply that commitment to the purchase. The listing's wording is: "If you have an existing Anthropic commitment, you can apply it here." To get started, the Charlotte AI page on the Claude Marketplace has a "Request to buy" option, and it invites buyers to contact the team to find the right path for their organization.